Constraints can both produce creativity and block it, according to the Intuition Pumps skill in Anthropic's bio-research plugin: some constraint gives a scientist something to build ideas around, while too many constraints prevent creativity. The skill lists both extremes as ideation traps, Too Many Fixed Parameters and Too Few Fixed Parameters. Its key principle on the matter is titled Fix One Parameter at a Time.